Taking over message history in the Claude SDK tool runner (beta), by modifying its messages inside the loop body, switches off the automatic append for that iteration. The runner adds neither the assistant message nor the tool results from the turn. Keeping the conversation valid becomes your responsibility. If you want the turn to count, append the assistant message and a tool result yourself.